**Configuration checklist for a Claude Agent SDK (TypeScript) session**

Run through these items when auditing session options, comparing each with the installed SDK version.

- [ ] **Permission mode string.** If the configuration says `'manual'`, the SDK must be 0.3.200 or later. That release added `'manual'` as an accepted alias for `'default'` in SDK inputs. Either spelling selects the default permission mode.

- [ ] **No shadowed callback.** `canUseTool` is the callback through which a host answers permission prompts. `allowedTools` and `bypassPermissions` shadow it. Version 0.3.198 began printing a runtime warning when the callback is configured alongside either one. If the warning appears and the callback is meant to decide, review those two settings.

- [ ] **Credentials kept out of sandboxed commands.** The settings types gained `sandbox.credentials` in 0.3.187. It configures which credential files and environment variables are denied to sandboxed commands.

- [ ] **Credentials passed in masked form.** Denial does not suit a sandboxed command that needs a credential. For that case 0.3.199 extended `sandbox.credentials` with `mode:"mask"` and with `injectHosts`, which is set on each credential, for injecting masked credentials into sandboxed commands. A project on a version from 0.3.187 through 0.3.198 has the denial settings but not these two.

- [ ] **Model name.** The `claude-fable-5` model and its `fable` alias entered the SDK model types in 0.3.170, so the types in earlier versions include neither name.

Version 0.3.200 is the lowest release that satisfies every item on this list.